Adding a custom header for credentials to the egress gateway of self-hosted Claude Managed Agents can cost you the `Authorization` header. The gateway inserts a credential's value only into headers on its configured list, and a custom list overwrites the built-in one instead of extending it. To support a header such as `X-Service-Key` while still covering the default, write both names, `Authorization` and `X-Service-Key`, in `egress.swap_header_names` (environment variable `CMA_EGRESS__SWAP_HEADER_NAMES`).